`"0 20 * * *"` paired with the timezone `America/New_York` makes a Claude Managed Agents scheduled deployment (beta header `managed-agents-2026-04-01`) start a session at 8:00 PM local time, whether EST or EDT is in effect. The cron expression is compared literally with the wall clock. On changeover days that rule has side effects: a local time that never occurs when clocks spring forward, 2 AM for example, is skipped, and a time that occurs twice when clocks fall back fires twice.